A gym's class schedule has to work on the front desk computer, on a trainer's tablet and on members' phones. Ingrid, who is designing it, wants to know at which screen widths a spec from Claude will describe changes.

The output template of the `design-handoff` skill answers that. The skill is part of the design plugin in Anthropic's GitHub repository anthropics/knowledge-work-plugins and generates developer handoff specs from a design. Its Responsive Behavior table uses three breakpoints, the widths at which a layout changes:

```markdown
| Breakpoint | Changes |
|---|---|
| Desktop (>1024px) | [Default layout] |
| Tablet (768-1024px) | [What changes] |
| Mobile (<768px) | [What changes] |
```

Desktop means above 1024px and holds the default layout. Tablet runs from 768 to 1024px, mobile is below 768px, and both rows record what changes.